# Decision guide: bad news about a goal in the siege skill

The judge in the math-proof plugin's `/math-proof:siege` skill plans rounds of worker queries and keeps a ledger in which the headline claim is tagged [GOAL]. Only the newest [GOAL] line in force is the goal. When results go against a goal, the response depends on where that goal came from.

**The problem itself posed the claim, and it is refuted.** This is the only case in which a REFUTED [GOAL] line ends the run.

**The judge chose the goal in round 1 of an open-ended task, and it is refuted.** The judge replaces the goal and the run continues.

**A raised goal is refuted.** A raised goal is a more significant statement adopted after an earlier goal was proved. Its refutation is not the run's verdict and needs no verify queries. The judge records a "REFUTED: [GOAL] …" line naming the refuting file, re-states the previously proved goal below it, and concludes on that result. The fallback is available because a raise leaves the proved goal and its [AUDIT] lines, which record checks by separate verify queries, in force as ordinary entries; that result is what the final document presents when the raised goal is not reached.

**A verify query finds a gap in the current goal's proof.** The status goes back to OPEN through a new [GOAL] line, and the PROVED line is retracted.

**A verify query finds a gap in the proof of a goal that was raised away from.** Its PROVED [GOAL] line must be retracted, and the judge decides afresh which statement is the goal.

**The wording merely seems poor.** The judge writes nothing. A further [GOAL] line for the same claim is reserved for status changes and for coming back to an earlier goal.